A general counsel reads a launch review memo drafted for his team and finds it more cautious than his company would be. He wonders whether the tool is broken or whether he set something up badly. The memo came from the Product Counsel Plugin (product-legal) in Anthropic's claude-for-legal repository, whose skills draw on a practice profile written during the cold-start interview. That profile is a configuration file recording the team's positions, such as what usually blocks a launch and what ships.

The closing note of the cold-start-interview skill speaks to his case: "When a skill's output feels off, that's usually a position to tune. The output will tell you which one." The likely cause, then, is one position in the profile, and according to the note the memo itself points to it. He can look there first and adjust that position.